# How `_meta` keys are named in the Model Context Protocol

In the Model Context Protocol (MCP) schema for protocol version 2026-07-28, clients and servers attach extra metadata to their interactions through a field called `_meta`. The contents of that field have the type `MetaObject`, defined as `Record<string, unknown>`: a map from string keys to values of any kind.

MCP keeps certain key names for protocol-level metadata, and an implementation MUST NOT make assumptions about the values stored at those keys. Individual schema definitions may also reserve particular names for purpose-specific metadata, and they declare those names themselves.

A valid key consists of two segments, a prefix and a name.

**The prefix** is optional. When present, it MUST be a series of labels separated by dots and closed by a slash (`/`). Each label MUST begin with a letter and finish with a letter or a digit, and the characters in between may be letters, digits or hyphens. Implementations SHOULD write the prefix in reverse DNS notation, so `com.example/` is preferred to `example.com/`.

**The name** follows the prefix. Unless it is empty, it MUST begin and end with an alphanumeric character (`[a-z0-9A-Z]`). Its interior may hold alphanumerics, hyphens (`-`), underscores (`_`) and dots (`.`).

Whether a prefix is reserved depends on its second label. If that label is `modelcontextprotocol` or `mcp`, the prefix belongs to MCP. This covers `io.modelcontextprotocol/`, `dev.mcp/`, `org.modelcontextprotocol.api/` and `com.mcp.tools/`. The prefix `com.example.mcp/` is free to use: `mcp` appears in it only as the third label, and the second label is `example`.